A café owner wants a calm loop of steam rising from a cup, to play on a screen in the shop, with no background tune and no captions across the picture. He is generating it with Kling 3 Pro through the QuickDesign CLI and asks whether he needs to say so. The QuickDesign skill notes that Kling 3 Pro's subtitle and music defaults are less aggressive than Seedance's. It still advises adding two lines to the prompt to be safe: `No music score.` and `No subtitles.` Following the skill's prompt skeleton of scene, then motion, then aspect ratio, his prompt could read:

```
A white cup of coffee on a wooden counter. Steam rises slowly.
<aspect ratio> format. No music score. No subtitles.
```

He fills in `<aspect ratio>` to match his screen.